Priya told her agent plainly not to save anything, yet the office relocation proposal is missing from the reply because the agent wrote it to a file. Her Python app shows a blank page.

In Claude Agent SDK plan mode (`permission_mode="plan"`, planning without executing), the agent may use the Write tool, which saves files, despite prompt instructions. The Claude Cookbook chief of staff notebook, configured for `claude-opus-5-5`, recovers such plans by monitoring the message stream for Write tool calls and extracting the `content` parameter. For each streamed message `msg`:

```python
if hasattr(msg, "content"):
    for block in msg.content:
        if hasattr(block, "type") and block.type == "tool_use":
            if hasattr(block, "name") and block.name == "Write":
                if hasattr(block, "input") and isinstance(block.input, dict):
                    if "content" in block.input:
                        write_tool_content.append(block.input["content"])
```

Here `write_tool_content` is a list created before streaming. Priya uses it as second priority, when the streamed text yields no plan.